Anders administers systems for a small manufacturer whose internal runbooks live at `http://wiki/`. He has been pasting pages into Claude Code by hand, because he once saw it decline to fetch that address and assumed that internal sites were off limits.

They are reachable by a different tool. WebFetch refuses hostnames that lack a dot, but `curl` run through Claude Code's Bash tool can reach both local and intranet servers:

```bash
curl http://wiki/
```

Anders usually doesn't even have to suggest it. WebFetch's refusal ends with `To reach a local server, use Bash with curl instead.`, and that sentence points Claude to the working route. The same approach covers a service on his own machine, such as `http://localhost:3000`. He stops pasting and asks Claude to read the runbook from the wiki.